**Q: How does the Common Room manager-report skill figure out which team is "my team"?**

It uses two lookups, done once per conversation. The skill, part of the partner-built Common Room plugin in Anthropic's knowledge-work-plugins repository, first has Claude call `commonroom_list_objects` with objectType `Me`, which returns the caller's `id` and `personas`. Teams are listed as objectType `Persona`, so Claude then lists Personas with a `stringFilter` on the `managedBy` field, using op `eq` and the caller's id as the value:

```json
{"type":"and","clauses":[{"type":"stringFilter","field":"managedBy","params":{"op":"eq","value":"<Me.id>"}}]}
```

Here `<Me.id>` stands for the id from the first call. The Persona ids that come back are the teams the caller manages. Claude passes them as `filters.personaIds`, and sub-teams are included.